A member can finish connecting a work account to Claude and then see requests fail at the very first tool call. In Anthropic's testing, that is what happens when the connecting device doesn't meet policy. From then on, Microsoft Entra checks the device recorded at the member's latest connection, not whatever device they currently use, until they connect again. Excluding the Claude applications from the policy eliminates the check, so they must stay assigned. This is how the Microsoft 365 connector supports a Conditional Access device compliance policy.